`failed` on the `database` check, found in a `not_ready` readiness answer, has two possible meanings on the self-hosted Claude Managed Agents Compose stack for development. The database rejected the server's login, for example because of a wrong password, or a connection that was already open broke. The server log tells which:

```bash
docker compose logs -f cma-server
```

Should the log mention neither problem, the next thing to verify is that the server can reach the database.